**I maintain a lookup table of Claude models that accept a region setting. Is one table enough, or does it depend on the platform?**

It depends on the platform, so key the table by both. Data residency, where `inference_geo` picks `"us"` or `"global"` for model inference, is available on select models only, and the selection varies:

* **First-party Claude API:** the longest list, with 18 models, including Claude Mythos 5.2, Mythos 5.1, Mythos 5 and Mythos Preview.
* **Claude Models on Google Cloud (Anthropic managed):** the same list minus Claude Mythos Preview, for the Messages API only.
* **Claude Platform on AWS:** the Claude API's list minus all four Mythos models.

Claude Fable 5.2, Opus 5.6, Sonnet 5.6 and Haiku 5.5 are examples supported on all three. Models older than the Claude 4.6 generation reject the parameter with a 400 error.